Tenants of a property management company message an assistant about leaky taps and broken heaters, and the assistant should open a repair ticket through the company's own function. Pasting the function's signature into the prompt leaves Claude with nothing to call. The Claude Messages API handles this with client tools, which are functions that the application runs itself. They are declared in `tools`, a top-level parameter of the request, and every definition carries three fields:

- `name` must match the regex `^[a-zA-Z0-9_-]{1,128}$`, so a name such as `repairs.open` or `open ticket` is invalid.
- `description` is detailed plain text on what the tool does, when it should be used and how it behaves.
- `input_schema` is a JSON Schema object that defines the expected parameters.

```json
{
  "tools": [
    {
      "name": "open_repair_ticket",
      "description": "Opens a repair ticket for a rental unit and returns the ticket number. Use it when a tenant reports something broken. It does not schedule the visit.",
      "input_schema": {
        "type": "object",
        "properties": {
          "unit": { "type": "string", "description": "The unit number, e.g. 4B" }
        },
        "required": ["unit"]
      }
    }
  ]
}
```